`ui/request-display-mode` is the request to use when an MCP App in Claude on mobile needs a vertically scrollable viewport of its own: the app asks for fullscreen presentation instead of rendering inline. Inline rendering is unsuited to that need, because the host caps the inline height and clips any content beyond it. An app that stays inline should fit itself to its content height and avoid depending on an internal vertical scroll container.